Wen is adding a video room page to a Next.js app and wants the call to close when a visitor leaves the page.

The partner-built Zoom plugin's `ui-toolkit/web` skill (anthropics/knowledge-work-plugins repository) gives a pattern for the Zoom Video SDK UI Toolkit. A `'use client'` component dynamically imports the package inside `useEffect` and stores the default export in a ref. It calls `joinSession` only if an `isMounted` flag is still true and the container exists:

```typescript
const uitoolkitModule = await import('@zoom/videosdk-zoom-ui-toolkit');
const uitoolkit = uitoolkitModule.default;
uitoolkitRef.current = uitoolkit;

if (!isMounted || !containerRef.current) return;
```

After that check, the component builds its config and calls `uitoolkit.joinSession(containerRef.current, config)`. The effect's cleanup function sets the flag to false and closes the session inside a try/catch:

```typescript
return () => {
  isMounted = false;
  if (uitoolkitRef.current && containerRef.current) {
    try {
      uitoolkitRef.current.closeSession(containerRef.current);
    } catch (e) {}
  }
};
```

If cleanup runs before the import finishes, the flag stops the join.